**Which Zoom Contact Center SDK fits where the integration runs**

Where a Zoom Contact Center integration runs decides which tooling it needs. On a phone as a native app, that means the Android/iOS Contact Center SDK binaries and their service lifecycle. Embedded in a website, it means the Contact Center web SDK/campaign script path. Running inside the Zoom client as a Contact Center app, it means Zoom Apps SDK APIs and events like `getEngagementContext` and `onEngagementStatusChange`. Picking the wrong one of these three is the top source of confusion, according to the Contact Center runbook in the Zoom plugin of Anthropic's knowledge-work-plugins repository.